**What baseline should a multi-agent design beat in a Claude cost search?**

Compare it with the model×effort frontier, the best cost-versus-score points you already found by testing single models at different effort levels earlier in the search. Beating your old production setup is not enough. The question to ask of any multi-model topology candidate is "does this beat what the effort dial gives for free?" If one model at a suitable effort setting reaches the same score for the same or lower cost on your eval, the team design has not cleared the bar and should not be adopted.